**How to tell that a unit of migration work is done**

To decide whether a piece of a language migration is complete, look for its output file at the location set by the naming rules. If the file exists there, the unit is done; what an orchestrator recalls is never the test. A Claude Code session that catches itself keeping track of progress in conversation is supposed to halt and write a manifest, with `scripts/queue_runner.mjs` named for the purpose. Anthropic's Claude Code Migration Kit sets out this approach in its CLAUDE.md under the heading "Queues live on disk."